An engineer prototypes an insurance-claims triage agent on the Claude API. The agent hands parts of a claim to other agents and asks a second model for a judgment before it finishes. The production account is on Amazon Bedrock, and the engineer plans to copy the agent definition over unchanged, including this block:

```json
{
  "multiagent": { "type": "multiagent_20261001" }
}
```

That plan needs revising. Multiagent orchestration in Claude Managed Agents is available on Amazon Bedrock in beta, but there the agent's `multiagent` block takes only the `coordinator` type. The `multiagent_20261001` type is not available on Bedrock. Advisor models, which the session's primary thread consults mid-turn for guidance while doing the work itself, are not available there either. For Bedrock, the engineer has to use `coordinator` as the block's type and design the triage flow without an advisor.